# The Config page in Claude for Government

Claude for Government keeps its controls for product behavior on the Config page, found in the admin portal under **Settings > Config**. Tenant administrators and organization owners use it to set things such as session limits, telemetry and which products members get. The tenant and each organization see the same page with the same list of settings.

## The chain of levels

The value that a member ends up with is resolved through five levels, in this order:

1. The Anthropic default
2. The tenant
3. Tenant-wide group settings
4. The organization
5. Organization group settings

Whatever one level sets is the starting point for the levels beneath it. Two of the five levels concern directory groups, which are groups supplied by the identity provider. Tenant-wide group settings come after the tenant and before the organization, and tenant administrators manage them. Organization group settings come last, reach only people who belong to both the group and the organization, and are managed by organization owners for their own organization.

## Kinds of setting

Position in the chain is only part of the outcome. Each setting also has a fixed kind that governs how values from different levels combine. The four kinds are the simple value, the restriction, the collection and the product switch.

## Reading the result

Expanding a setting opens its chain view, which reports the value in effect and where it came from. Settings that may hold secrets are handled differently: for telemetry headers, for example, the chain view confirms that a value is set and never displays the value itself.